Jonas is writing a plugin that he plans to share with the rest of his agency. It is not ready to publish, and he would rather not install half-finished work just to see whether it behaves.

Claude Code offers two launch flags for this stage, `--plugin-dir` and `--plugin-url`. Each one loads a plugin for a single session and installs nothing. Plugin authors use them to test a plugin before publishing. The first takes a local path, and the second fetches a `.zip` archive from a URL. Both are flags of the `claude` command, and both can be repeated to load more than one plugin. Jonas starts his test session with:

```bash
claude --plugin-dir ./my-plugin
```

An organization's administrator can block both flags with the managed `disableSideloadFlags` setting, in which case Claude Code exits `1` without starting.